**`anthropic-version` and `anthropic-workspace-id` on Create Skill Version**

`anthropic-version` and `anthropic-workspace-id` are the two headers that the Claude API's Create Skill Version endpoint, `POST /v1/skills/{skill_id}/versions`, accepts as optional. Each takes a string value. The Claude Platform on AWS curl example for this endpoint sets both of them, as in these lines:

```bash
-H 'anthropic-version: 2026-10-21' \
-H "anthropic-workspace-id: $ANTHROPIC_AWS_WORKSPACE_ID"
```